# How to Run a Python Agent Against a Local Git Repository

These steps connect the Git MCP (Model Context Protocol) server to an agent written with the Claude Agent SDK for Python, following the Claude Cookbook observability agent example.

**1. Find the repository root.** `mcp_server_git` needs a valid Git repository path, and `os.getcwd()` may return a subdirectory. Ask Git for the top level instead.

```python
import shutil
import subprocess

git_executable = shutil.which("git")
if git_executable is None:
    raise RuntimeError("Git executable not found in PATH")

git_repo_root = subprocess.run(
    [git_executable, "rev-parse", "--show-toplevel"],
    capture_output=True,
    text=True,
    check=True,
).stdout.strip()
```

**2. Describe the server.** A local MCP server is a dictionary entry whose key is the server name and whose value holds a `command` and its `args`.

```python
git_mcp = {
    "git": {
        "command": "uv",
        "args": ["run", "python", "-m", "mcp_server_git", "--repository", git_repo_root],
    }
}
```

**3. Open the client, send a query and collect messages.** The dictionary goes into `mcp_servers`.

```python
from claude_agent_sdk import ClaudeAgentOptions, ClaudeSDKClient

messages = []
async with ClaudeSDKClient(
    options=ClaudeAgentOptions(
        model="claude-opus-5-5",
        mcp_servers=git_mcp,
        allowed_tools=["mcp__git"],
        disallowed_tools=["Bash", "Agent", "WebSearch", "WebFetch"],
        permission_mode="acceptEdits",
        setting_sources=[],
    )
) as agent:
    await agent.query(
        "Explore this repo's git history and provide a brief summary of recent activity."
    )
    async for msg in agent.receive_response():
        messages.append(msg)
```

**4. Read the answer.** The final text is on the last message, at `messages[-1].result`.

While the agent works, its tool calls carry names of the form `mcp__<server>__<tool>`. Because the server was registered under the key `git`, the example's run with `claude-opus-5-5` called `mcp__git__git_log`, `mcp__git__git_status` and `mcp__git__git_branch`. The single entry `"mcp__git"` in `allowed_tools` is how the example permits this server's tools.